**Logs show a `.deleted` webhook landing ahead of the `.archived` webhook for the same resource. Bug?**

That's permitted behavior. Claude Managed Agents webhooks (beta) aren't guaranteed to be delivered in the order the events occurred, and a `.deleted` event can arrive before the `.archived` event for the same resource. Sessions show it too: `session.status_idled` might reach you before `session.outcome_evaluation_ended`, even if the outcome was produced first.

Drive your application state from the resource you fetch through the API instead of from the arrival order. When a session event comes in, for instance, retrieve the session by `data.id` and use what it says. A `.deleted` event leaves no object to fetch, so treat that event itself as final.